If a multipart upload labels a file part `files`, without brackets, the Claude Plugins API does not read that part. A Claude Enterprise organization posting to `/v1/organizations/plugins/{plugin_id}/versions` therefore has to check the part name that goes on the wire. A correct cURL option, which sends the local `SKILL.md` under its path inside the Plugin, is:

```bash
-F 'files[]=@SKILL.md;filename=skills/review-pr/SKILL.md'
```

The required part name for Create Plugin Version is `files[]`.